**`distinct_artifacts_created_count` and `distinct_projects_created_count`**

`distinct_artifacts_created_count` and `distinct_projects_created_count` report how many distinct artifacts and projects a user created in claude.ai. They belong to `chat_metrics` in the response of `GET /v1/organizations/analytics/users`, which Claude Enterprise organizations call with a `read:analytics` API key. Both are exact in date-range mode, the rollup enabled by `starting_date`. A creation belongs to exactly one day, so the per-day counts never overlap, and summing them over the window gives the exact number of distinct creations.